Twelve to twenty social captions written in a single pass tend not to sound alike from start to finish. The first few stick to the tone the brief describes, and the later ones slide toward generic, corporate-sounding marketing copy, a change that business owners pick up on right away. Anthropic's small-business plugin records this tendency as caption voice drift, one of the gotchas listed for its social-content-engine skill.